**When an edit to a live app is saved on the spot**

You replace the logo on a live Linked billing app, and the upload itself saves it. You change a redirect URI, click **Save changes**, and that is saved too. Nothing asks you to confirm, no domain is checked, and Anthropic doesn't review the edit, so check your values before you save. In the Claude Platform OAuth beta, this behavior applies when your organization is invoiced for API usage and buys no prepaid credits, which is known as invoiced billing.